**When a proxy holds the AWS credentials and checks user tokens**

An organization may run a proxy that validates OpenID Connect tokens from Okta, Microsoft Entra ID or a similar provider and then calls Amazon Bedrock using AWS credentials of its own. Claude Desktop on 3P can work with that design. Users authenticate with the provider, and each inference request goes to the proxy address in `inferenceBedrockBaseUrl`, carrying the user's token in an `Authorization: Bearer` header. The approach is called identity provider sign-in, and it requires Claude Desktop 2.7032.0 or later.